On a planning call for a crossword-clue generator, someone assumes that one of the two ways to get Claude through AWS must be replacing the other, and asks which one is "current." The developer needs an answer before choosing a client.

Neither replaces the other. Claude Platform on AWS and Amazon Bedrock are separate offerings that coexist, and the need selects between them. A team that wants AWS-native IAM access control and billing along with full Anthropic API parity picks Claude Platform on AWS, which Anthropic operates and which matches the first-party API on the same day, apart from some per-feature exceptions. A team that needs Bedrock's own ecosystem picks Bedrock, which AWS runs with varying release schedules and a feature subset.

The crossword team wants IAM, AWS billing and the first-party API surface, and uses nothing from Bedrock's ecosystem, so Claude Platform on AWS fits.